Hard-coded rule and account IDs were fine while a Python comic-shop newsletter writer was an experiment. Now it is going live in three environments, and the developer is about to template those IDs into the code at build time.

For production workloads on Workload Identity Federation, which exchanges an identity provider's JWT for a short-lived Claude API token, the recommended pattern is a client built with no arguments rather than explicit credentials:

```python
from anthropic import Anthropic

client = Anthropic()
```

The SDK resolves credentials from environment variables or the active profile, so one container image ships everywhere. Each environment injects its own values:

- `ANTHROPIC_FEDERATION_RULE_ID`
- `ANTHROPIC_ORGANIZATION_ID`
- `ANTHROPIC_SERVICE_ACCOUNT_ID`
- `ANTHROPIC_WORKSPACE_ID`
- `ANTHROPIC_IDENTITY_TOKEN_FILE`

He should also confirm that `ANTHROPIC_API_KEY` is unset wherever the image runs, because a leftover key ranks above these variables and silently overrides federation.